**`store_config` and the worker signing key**

The `store_config` table of self-hosted Claude Managed Agents holds the key that signs workers' tokens, in the row `worker_token_key`. To replace it, make sure every server has stopped, then run:

```sql
DELETE FROM store_config WHERE key = 'worker_token_key';
```

The new release creates another key when it starts. Do this during the upgrade, right after the database backup, if you rotated the encryption key because it might have leaked. Otherwise, anyone with the earlier key and an old backup can still sign workers' tokens.